Some properties of a designed binder are lab-only: expression/SEC (size-exclusion chromatography), affinity/kinetics, a specificity panel, Tm (melting temperature), protease/serum stability, structure, immunogenicity assays and PK (pharmacokinetics). A report must name all of them as unchecked, together with any item from Parts A and B of the skill that was skipped because a tool was absent, because of licence or time, or because no sequence was available. In Anthropic's binder-gauntlet dossier template, this accounting is headed "Not checked, and why".